The Claude Docs connector changes where Claude Code puts a document written for other people. While it is connected, a request for a spec, a proposal, or a write-up of the plan worked through in the session goes to Claude Docs instead of an artifact page, the interactive web page Claude Code can publish to claude.ai. Claude hands over the doc's link once the draft exists. Documents that belong in the codebase, such as a README, remain files.